**Twenty-four tools under six prefixes**

Twenty-four tools, sorted by how their names begin, fall into six groups of uneven size. Eight names start with `find_`, seven with `describe_`, four with `upsert_` and three with `list_`, while `run_` and `search_` each begin a single name. This is the tool set shown in the Claude marketplace for the Adobe Customer Journey Analytics plugin, which gives users access to their Adobe Customer Journey Analytics data directly in Claude.